**With EFS, the safety data goes into our own bucket. If we attach a customer-managed key, does the data arrive already encrypted, or is that left to us afterward?**

It arrives encrypted under your key. When a customer-managed encryption key (CMEK) is attached to a Claude Platform workspace that uses Enterprise Frontier Safeguards (EFS), Anthropic encrypts the workspace's Sealed Safety Data under that key first and then writes it to your bucket.

This is also why an EFS workspace can hold a key although EFS is zero data retention (ZDR): the Sealed Safety Data gives the key something to encrypt. A workspace on legacy zero data retention (Legacy ZDR) can't have a key attached. EFS is in beta.